**Talk outline: ten minutes on the Rust SDK for the Claude API**

**Opening: status.** The Rust SDK launched in public beta on December 16, 2026. One command installed it from crates.io:

```bash
cargo add anthropic
```

Tell the audience early that the version was below 1.0, and that until 1.0 a minor release could bring breaking changes.

**Part one: what came in the crate.** At launch the SDK provided typed requests and responses, streaming, structured outputs, retries, pagination, and OpenTelemetry tracing.

**Part two: credentials.** An API key was one of three options. The SDK also accepted Workload Identity Federation and a profile from the `ant` CLI, so a team without a key in its environment could still authenticate.

**Part three: where it ran.** Besides the Claude API itself, the launch covered these platforms:

- Amazon Bedrock
- Claude Platform on AWS
- Claude Models on Google Cloud (Anthropic managed)
- Claude Models on Google Cloud (Google managed)
- Microsoft Foundry

**Expected question: "Is the SDK's tracing the same as API tracing?"** They were announced separately. OpenTelemetry tracing was listed as a feature of the SDK. API tracing is a platform feature in which the API exports spans, its records of requests, to an OpenTelemetry destination. On December 15, 2026, API tracing became available on Claude Models on Google Cloud (Anthropic managed), where someone with the `roles/claude.admin` role adds the destination in the Claude Console or with the Admin API. Name the Anthropic managed offering precisely when answering, because that release named only that form of the Google Cloud service, while the Rust SDK supported both forms.